**AG-UI adapter for Claude Managed Agents**

The AG-UI adapter for Claude Managed Agents (beta) has two jobs in the CopilotKit quickstart. It maps each chat thread to a managed session, which is a running agent instance that holds the transcript and runs tools in a sandbox. It also streams replies token by token. The personal finance assistant in `managed-agents/copilot-kit-ag-ui` of the `anthropics/claude-quickstarts` repository shows the adapter in use.